Dispatchers at a freight company rely on a load-planning assistant built on Claude Haiku 5.5. The engineering lead wants to learn whether live requests ever feed Claude outdated reasoning, but won't approve anything that alters what the model sees during a shift.

On Claude Haiku 5.5, a request that fails the prefix check (because `system`, `tools` or an earlier message changed after a thinking block was produced) might get no error, and the failing blocks then reach the model. The Claude API offers a passive way to spot them:

1. Send the beta header `thinking-binding-controls-2026-08-01`.
2. Leave `prefix_mismatch_behavior` unset.
3. Log the `input_transformations` array from every response.

The header adds that array and doesn't change what the model receives, which meets the lead's condition. Each failing block that reached Claude shows up as its own `thinking_mismatch_allowed` entry. The code must still catch the 400 error, which this model can also return.